**Q: Our Slack channel has zero integrations set up. I figure Claude Tag is useless there until an admin connects something, right?**

Not so. With no connection at all, Claude Tag can still answer from the channel itself, which is useful for recovering prior decisions:

```text
@Claude what did this channel decide about the retention policy, and when?
```

Answers like this come from two places: that channel's history and Claude Tag's memory, which is how its knowledge of a channel accumulates. You only need a "Knowledge and docs" connection when you want Claude to search outside sources such as Google Drive, Notion or Confluence.